**Design note: keeping conversation history in a C# chat service that uses beta compaction**

*Context.* The service calls `client.Beta.Messages.Create` in the Anthropic C# SDK with compaction (beta) enabled, and each assistant reply is appended to a `messages` list that the next request sends back. A reply arrives as `BetaMessage.Content`, an `IReadOnlyList<BetaContentBlock>`. That element type is a discriminated union, a wrapper that holds one of 18 possible block kinds and exposes a `TryPick*` method for each.

*Constraint.* Responses and requests use separate block types. A request needs `BetaContentBlockParam`, the compiler refuses to assign a `BetaContentBlock` to it, and the C# SDK offers no `.ToParam()` conversion.

*Rejected option.* Extracting only the text blocks and rebuilding a message from them would drop the thinking and compaction blocks from the history.

*Decision.* Every block is rewrapped from its own JSON, whatever its kind, which carries thinking and compaction blocks forward unchanged:

```csharp
using System.Linq;
using Anthropic.Models.Beta.Messages;

messages.Add(new BetaAssistantMessageParam { Content = resp.Content.Select(b => new BetaContentBlockParam(b.Json)).ToList() });
```

*Monitoring rule.* The service records whether compaction worked without recording what it produced. `BetaCompactionBlock.Content` is null after a failed compaction, so a null check supplies the status. The content itself can hold secrets and therefore stays out of logs and out of the user interface:

```csharp
foreach (BetaContentBlock block in resp.Content)
{
    if (block.TryPickCompaction(out BetaCompactionBlock? compaction))
    {
        Console.WriteLine($"compacted: {compaction.Content is not null}");
    }
}
```